**Q: If a law took effect after we configured the claude-for-legal AI Governance plugin and the assessment turns it up, it gets called out in the output. Do I have that right?**

A: You do. The `aia-generation` skill, which produces AI impact assessments, names this as a failure mode: the `## Regulatory footprint`, the list of regimes set at the plugin's cold-start interview, may have been written before a regime that now matters existed or took effect. When Claude re-derives the applicable regimes and surfaces one that is not in the footprint, the skill tells it to do three things: flag the regime in the output's recommendation section, cite the authority, and recommend updating the footprint. Claude also researches that regime's risk classification alongside the applicable regimes already listed.